**Q: I upgraded to Claude Ultra through Google Play and got charged the whole price, even though my old plan had time left. My renewal date looks odd too. Is this a billing error?**

That is the expected behavior for Google Play subscriptions. If you subscribed to Claude through Google Play, you're charged the full price of your new plan when you upgrade to Ultra. The time left on your old plan still counts: its unused value is converted into extra days on your new plan. Those added days explain the renewal date, which lands a few days later than a full month after the upgrade. Mobile pricing for Ultra may also differ from the $200 per month web price, depending on your app platform.